# How to get approval for several ad changes

The ad-manager skill in Anthropic's Small Business plugin sets out how Claude should ask a business owner to approve a group of ad changes. The steps below follow its gotchas reference file, and the dollar amounts are its sample data.

**1. Split the plan.** A message such as the following hides four decisions behind one question, and the file marks it as bad:

```
Here's the plan: pause Emergency Repair, raise Spring Tune-Up to USD 75/day,
narrow the geography, and publish two new ads. Sound good?
```

Agreeing to "the plan" is not agreeing to each money decision inside it. The fix is four separate blocks and four separate yeses.

**2. Order by priority.** Lead with the change that saves money. It is the easiest one to approve, and it funds the others.

**3. Lay out a budget change in full.** The file's model approval block has five fields and a closing question. *Change* names the action. *Costs today* and *After* each give a monthly and a daily figure, for instance USD 1,200 a month (USD 40/day) falling to USD 840 a month (USD 28/day). *Net* states the savings and the expected effect on leads. *Reversible* says whether the change can be undone. The block ends with "Proceed?"

**4. Handle "just do all of it."** When the owner asks for everything at once, the skill tells Claude to restate the total dollar impact in a single line and get a yes on that number specifically. The file's wording is:

```
that's USD 860 saved and USD 460 added, net saving USD 400 a month, four changes. Confirm?
```

That line carries the amount saved, the amount added, the monthly net and the count of changes.